Setup of the Claude for Manufacturing plugin never blocks on an unanswered question, so a plant needs a record of what remains missing and what it costs in function. For every outstanding item, Claude is told to state the item, the skills it affects and the way each one degrades, working from the degradation map in `reference/config-profile.md`. That record is the gaps list, which the `onboarding` skill regards as its most useful output.